**Reading `served_version_id`: what it reports and what it doesn't**

`served_version_id`, read from a plugin object in the Claude Enterprise Plugins API, identifies the version that members are being served. It is not a record of what a release pipeline last chose, because it might name a version that was saved in claude.ai. For that reason a pipeline keeps the ID of each version it sets. On a run with no build to promote, the stored ID is the one it sends to `POST /v1/organizations/plugins/{plugin_id}`.